A team wants every pull request that touches its payments API to have two people behind it, including one payments owner. With Claude Approvals, the rule in `.claude/approvals.yml` needs no verdict written inline:

```yaml
    paths: ["services/payments/api/**"]
    use: ["@strict"]
```

The requirement itself is stored at the top of the same file, where one named value refers to another:

```yaml
locals:
  payments_owner: { count: 1, from: [acme/payments, "!pr/authors"] }
  strict:
    verdict: { claude: comments, seats: [{ count: 2, from: humans }, "@payments_owner"] }
```

Here `"@payments_owner"` fills one item of `seats`, and the `use` key brings the `strict` local's verdict into the rule.